An online bookseller receives messages from strangers all day. A friend warns him that text can be planted where an AI assistant will read it, telling it to do something its owner never wanted. He asks how Anthropic's agent app deals with that risk.

The risk is called prompt injection: hidden instructions aimed at the AI. Anthropic says that the defenses of Claude Duet, its app where Claude works as a proactive agent, against hidden instructions and prompt injection come from the company's browser-use research. Anthropic adds that its models and safeguards also cover this risk more broadly. The topic is relevant because Claude Duet reads email and has a virtual machine with its own browser. When introducing the app, Anthropic said it was continuing to develop and strengthen Claude Duet's protections.